**Keeping sample pairs clear in a prompt**

Sample input/output pairs in a Claude prompt should be easy to tell apart from the instructions around them, and their purpose should be stated. Wrapping them in XML tags gives them clear structure, saying outright what they are removes ambiguity, and a short explanation covers any pair whose quality is not self-evident. These three habits belong to the best practices for providing examples to Claude.